**Q: Where's the edit button for the scope on a connected authorization server in Claude Tag? I need to request an extra one.**

You can't change it in place. To alter the **Scope**, the **Resource**, or the **Allowed API paths** of a connected authorization server, an admin has to remove the server and then connect it again with the new values. Be aware that the reconnected server comes back without any **Methods** or **Path prefixes** limits, and it stays unrestricted in those respects until you set them again in the connection's **Edit connection** dialog. Note those limits before removing the server, and look up the current resource, scope, and allowed API paths in your own records, because the console doesn't display them.